After a draft is checked, the chat shows just two lines, the verdict and the counts, while the detail goes into an artifact. That scorecard opens with the one fix that matters most, displays pass, fail, or flagged for every question in a single strip, and gives each question a row containing its status, the deciding quote, and a concrete fix. Claude first shows the skill for review, then runs it once on the user's example. Anthropic specifies this format in its sample prompt for a reusable QA-check skill, in its report on checking Claude's work.